**A month-end procedure explained for the fifth time**

Every month someone types out the same closing procedure for the agent: which steps to follow, what background matters, which practices to respect. Those typed instructions are prompts, which apply at the conversation level and suit one-off tasks. Claude Managed Agents (beta) offers a place for guidance that recurs. The workflow, context and best practices are kept as a filesystem-based resource that loads on demand and is reused across conversations. That resource is called a skill.